An organization might have one service on Claude Mythos 5.1, another on Claude Fable 5.1 and a third on a Claude Opus model. Whether each is headed for `claude-fable-5-2` or for `claude-mythos-5-2` (open only to organizations verified through Anthropic's verification programs), the step-by-step instructions for all three starting points are in one place: the Claude Fable 5.2 and Claude Mythos 5.2 migration guide.